A freelance engineer named Priya is writing a Model Context Protocol (MCP) server that publishes her client's PDF workflow file by file. She needs clients to tell folders from files and is about to add a custom flag of her own.

SEP-2640, the MCP Skills Extension (Final, created 2026-04-23), already supplies the marker. A directory resource is an MCP resource whose `mimeType` is `inode/directory`. When a skill (a directory of agent instructions with a `SKILL.md`) is served as individual files, every directory level counts as one. That includes the skill root, `skill://pdf-processing`, and each subdirectory, such as `skill://pdf-processing/templates`. A nested folder therefore appears in a listing like this:

```json
{
  "uri": "skill://pdf-processing/templates/regional",
  "name": "regional",
  "mimeType": "inode/directory"
}
```

These are the resources that the extension's optional `resources/directory/read` method accepts, on servers that declare `directoryRead: true`.